Say an agent in Claude Managed Agents already has a roster of agents to coordinate, and a new job arrives that spans hundreds of documents. The roster can stay in place while phased background runs are added, because the two combine on the same agent. The addition is this entry, placed in the agent's `multiagent` configuration of type `multiagent_20261001`:

```
workflows: {type: "enabled"}
```

That entry enables dynamic workflows alongside the roster.